Rafael handles finance at a company that already pays Anthropic directly for its Claude Platform organization. Now the engineering team wants to use Claude inside Linear, the product development system, and Rafael asks whether that usage can come through the Anthropic bill he already manages.

Linear's Claude Marketplace listing says Linear supports linked billing, which is in beta. The condition is that Anthropic bills the Claude Platform organization directly; Rafael's company meets it. Such an organization can be linked in Linear, and once it is, Anthropic bills the company for the Claude usage that happens in Linear. Rafael should keep in mind that the feature is labeled beta, and that it covers Claude usage only, since any subscription Linear charges is billed separately.